Who to contact in Claude for Government depends on the kind of question. If it concerns what access you have or your usage allowance, take it to your organization's owner. If it concerns the app itself, for example when something in Claude Desktop isn't working, it belongs with your IT help desk, which may ask for a diagnostic report.